**Q: How many separate steps does CMEK take in the Claude Console, and which one is the point of no return?**

On Claude Platform, setting up a customer-managed encryption key (CMEK) from AWS KMS takes three distinct actions on the Data retention page:

1. **Add:** register the key in the **Encryption keys** list with **Add key**.
2. **Verify:** click **Verify** next to the key and look for **Connected**.
3. **Attach:** select a workspace and assign the key to it under **Encryption key**.

Registering the key and protecting a workspace with it are separate things. The third action is the irreversible one: an attached key can't be removed from the workspace or replaced, and Anthropic can't recover the protected data if the key is deleted.